Batching is the recommended way to send progress updates with async tools on the Claude Messages API. A progress update is a late `tool_result` block with `status: "running"` that carries partial output of an unfinished call. Every update takes one request and one response from Claude, so the application gathers whatever the tool emits between requests and puts all of it in a single `tool_result` block for that call.